Cheaper than the best passing configuration, yet far short on quality: this was the result for the mid Claude tier at medium effort in a measured migration on a frontier-hard eval. A replay reaches that configuration in two moves from the higher entry tier's medium-effort pass. It first probes the mid tier at low effort, which the real program never ran, and raises effort to medium if low fails. Those moves are the step down on pass and step right on fail of the model × effort cost walk.